**A new error for unexpected roles in the Go SDK's `mcp` package (Claude API, v2)**

A role that is neither `user` nor `assistant` was simply carried over into the resulting message by v1 of the Claude API Go SDK's `mcp` package. Once the code runs on v2 (API version `2026-10-21`), the same role produces an error instead of a message. The error's type is `*mcp.UnsupportedValueError`, and the function that returns it is `mcp.ToMessage`.